A two-person team building a bike-rental support bot wants Claude to reach an MCP server in their cluster. They would prefer not to register the cluster's OIDC issuer and write federation rules, and they are comfortable handling certificates themselves.

Manual provisioning suits them. The Anthropic Helm chart for MCP tunnels, a research preview on Claude Platform, switches to it with one setting in `values.yaml`:

```yaml
setup:
  enabled: false
```

This path exists for people who would rather skip Workload Identity Federation. The chart then makes no API calls, its setup component does not run, and no cert-renew CronJob is installed. The team creates the tunnel in the Claude Console, gets the tunnel token there, and records the tunnel domain from the detail page. They generate a CA and server certificate, register the CA in the Console, and supply credentials as Kubernetes Secrets. Signing a fresh certificate at renewal is their job.